A network secret on a Claude Code cloud environment, meaning an API key that Anthropic's agent proxy adds to requests, can be tested from a session. Start a cloud session in that environment and ask Claude to call the API, for example with `curl`. If the secret works, the API answers as though the key had been in the request. The key itself doesn't show up among the session's environment variables.